Only the literal value `true` turns on either of the two options that loosen Claude Code's `sec-default` mod, the plugin that keeps an organization's policy out of reach of the plugins a person installs. Any other value leaves them off. Where the first of them reads as unset, deny rules and asks still hold over a person's plugins, apart from the plain prompt. That first option is `allowModsToOverrideDenyRules`, and the one that follows the identical reading rule is `allowModsToWriteUserSettings`.